Pooja Brown, Tribe AI's CTO, gave her view in Anthropic's case study of which engineering questions still fall to people. She said debates such as monolith versus microservices, two ways of structuring software, are gone and "have become Claude's problem." What is left, in her opinion, is human judgment, human experience, and understanding the real problem one is trying to solve.